The anchor `#claude-opus-4-8`, added to the overview of the system prompts release notes, points to the prompt text for Claude Opus 4.8. The prompt shown there is the one the model uses on claude.ai and in the Claude apps. Written out in full, the link is https://platform.claude.com/docs/en/release-notes/system-prompts/overview#claude-opus-4-8, which belongs to the Claude Platform documentation.